Confusion-matrix metrics are the natural family for a classification task in a Claude app eval. On the positives, report precision (the share of predicted positives that are correct) and recall (the share of actual positives that were found). On the negatives, report specificity, the share of actual negatives correctly rejected. Add the false-positive rate, the share of negatives wrongly flagged. Each is reported separately, with overall accuracy alongside.